The Zoom plugin is a Claude plugin for planning, building and debugging Zoom integrations, kept under `partner-built/zoom-plugin` in Anthropic's knowledge-work-plugins GitHub repository. Its video-sdk skill includes a file titled "Android High-Level Scenarios" that lists five scenarios for the Zoom Video SDK on Android. In order, they are a telehealth mobile room, a creator live session app, support escalation with media, field operations collaboration, and an education small-group Android client.